**Handle (MCP specification term)**

A handle, in the MCP (Model Context Protocol) specification, is an ID that an MCP server gives Claude when a tool creates a record, such as an event or a shopping cart. Claude hands the ID back in later tool calls, and the server uses it to find the record. A coat check works the same way: a person hands over a coat, receives a ticket, and later returns the ticket so the attendant can find the coat. Handles let a server keep state even though the current version of MCP has no MCP sessions.